Before adding a homework helper to its study-planner product, a small team wants to know how the underlying model was tested for safety and what was decided about releasing it. An engineer has been collecting forum posts and second-hand summaries into a shared document, and nobody is sure how far to trust them.

The model they call is Claude Opus 4.8 (`claude-opus-4-8` on the Claude API), and Anthropic has a document for this question: the Claude Opus 4.8 system card. It covers the safety evaluations and the deployment decisions for that model version. The address is https://www.anthropic.com/claude-opus-4-8-system-card, on the anthropic.com site.

The engineer can replace the collected links with that one. The team should also note that Claude Opus 4.8, released May 28, 2026, is a legacy model and that Claude Opus 5.6 is the current Opus model.